The Gainsight (Customer Communities) plugin for Claude, which connects a Gainsight Customer Community to Claude, lists 13 tools on its marketplace page. Their names fall into three groups by prefix. Four begin with `admin_`, six begin with `analytics_` and three begin with `search_`, which makes the analytics group the largest of the three.